**Support reply: "Conversations changed on the day you added our user profile"**

Hello Dana,

You reported two things about conversations that your team had open on `claude-opus-5-6` through our service: some replies no longer built on earlier reasoning, and some conversations continued in new message threads. Both trace to the same change.

Your company buys Claude API access from us, so we created a `passthrough` user profile for it and began sending that profile's ID with your requests. For a conversation already under way, this counts as a switch from no ID to a `passthrough` ID. The Claude API treats any mid-conversation switch between a `passthrough` ID and a different ID, or no ID, in this way:

1. It can drop the earlier thinking blocks, which hold the model's prior reasoning. It handles them as it handles thinking blocks from another account, and the next answer is produced without that reasoning.
2. A token count can leave those blocks out.
3. A request to continue a message thread returns a `404` error.

The third effect explains the new threads. After the `404`, the SDK thread helper replays the conversation in a new thread.

These effects are expected in conversations that are in progress when an end customer's `passthrough` ID is first sent, and the guidance is to send the ID anyway, so we won't remove it. Removing it now would itself be another switch. We send the same ID on every request in a conversation, token counting requests included, so conversations started since the change carry one ID throughout.

Regards,
Platform support